Database queries or downstream calls inside your MCP (Model Context Protocol) server can show up nested under the Claude API's OpenTelemetry spans. For that, your server needs a parent to attach its spans to, and the API supplies one whenever the original request had a `traceparent` header or its spans go to a destination, meaning a configured OTLP endpoint. During a tool call, that parent reference points at the MCP client span. Look for it as the W3C `traceparent` inside `params._meta` of requests like `tools/call`.